A freelance developer wants to push edited Python files into a running test container of Anthropic's computer use demo without building a new image. It worked once, but after she opened the app in a browser and copied files again, her edits did not show up.

The `verify` skill in the `computer-use-demo` directory of the claude-quickstarts repository describes both the technique and its limit. The command copies sources over the copy baked into the image:

```sh
docker cp computer_use_demo/. cu-verify:/home/computeruse/computer_use_demo/
```

Here `cu-verify` is the name the skill gives the test container. The copy has to happen before the first browser session compiles the script, because Streamlit's file watcher does not notice `docker cp` replacements once a session has run. For another round of edits she recreates the container, copies the files in, and only then opens a session.